**Q: Claude Code has been acting strangely since I installed a few mods. What's the quickest way to tell whether one is to blame?**

Start a session in safe mode:

```bash
claude --safe-mode
```

Safe mode turns off users' mods, the plugins that run code inside Claude Code, so you can check whether the problem persists without them. Keep one version condition in mind: from Claude Code v2.1.326, mods that count as your organization's own stay on in safe mode. On those versions, a problem that remains in safe mode could still come from a mod your administrator set up in managed settings, because that mod is still running.